A campground operator sees that early June is filling slowly while late June is nearly booked. A summer-wide average would hide that gap, and she wants advice on rates that respects it.

Anthropic's anthropics/commerce-agents repository addresses this in the merchant agent's pricing-promotions skill. For a date-bound recommendation, one that applies only to certain dates, the skill tells Claude to anchor on occupancy or sell-through pace for the dates in question rather than on a season average. The recommendation is given per date range or tier, each with the dates or the days-out figure that drives it. Ranges that the pace does not support are left alone. For the campground, early June would be judged on its own pace with its driver named, and late June would get no change unless its own pace supported one.